Inspector notes, an inspection export, an operator report or a customer complaint can each supply the starting finding, whether typed in conversation, pulled from Microsoft 365 or pasted. Once an inspection result or suspect lot has started things, six more steps follow: the nonconformance is written, history is searched for the same problem, prior tickets, inspection data and production history are read on a single timeline, candidate causal chains are ranked, the 8D report is drafted, and a customer-facing pack is produced with a redaction pass. These seven steps make up the `inspection-to-capa` skill in Claude for Manufacturing.